A linking attempt in Claude Platform's Verification Portal is browser-local until verification succeeds. If you start linking an AWS account, Google Cloud project or Azure subscription and haven't yet passed verification, the attempt is saved in your own browser only. Other admins who look at the portal during that period see the account as not linked.